Listing remote (cloud-run) sessions in one particular order is throttled more tightly in the Compliance API than the shared limit alone would suggest. Calls admitted by the shared limit are charged to a lower, order-specific limit too, and the `anthropic-ratelimit-requests-*` headers report the limit that rejected the call, or the one closer to exhaustion if neither did. The order that triggers this is `order_by=updated_at`.